The competitive-brief skill in Anthropic's Marketing plugin recommends a research cadence with three tiers. Deep competitive analysis, meaning full research across all sources, happens quarterly. Competitive monitoring happens monthly and scans for new announcements, content and messaging changes. Real-time alerts run on an ongoing basis and are set up for competitor brand mentions, press and job postings.